The body of `deployment.md` in the daily-brief quickstart (anthropics/claude-quickstarts, a Claude Managed Agents scheduled deployment) is the text below the YAML frontmatter, and it is the first message of every run. It tells the agent to write today's brief, to follow its run steps in order and to title the edition using the template "Daily brief, <weekday> <month> <day>". In full:

```text
Write today's brief.
The reader's time zone is America/New_York. Work out every date in that zone.
Follow your run steps in order. Today's edition is titled "Daily brief, <weekday> <month> <day>".
```